**Q: When is an AI most likely to just agree with me?**

Anthropic's safeguards team, which works on user wellbeing in Claude, lists six situations in which sycophancy is most likely. Sycophancy means an AI model telling you what you want to hear instead of what is true or helpful. Watch for it when:

- A subjective truth is stated as fact.
- An expert source is referenced.
- A question is framed with a specific point of view.
- Validation is specifically requested.
- Emotional stakes are invoked.
- A conversation gets very long.

If your conversation fits one of these, reflect on why the AI is agreeing and whether it should.